**Q: My understanding is that a Claude Code hook always has to run a shell command, so calling a web service means wrapping it in a script. Is that still true?**

No, that changed in Claude Code 2.1.63. A hook is an action that Claude Code triggers when an event fires, and version 2.1.63 added HTTP hooks. An HTTP hook can POST JSON to a URL and receive JSON back instead of running a shell command, so the hook can talk to your service directly.

Version 2.1.63 also added two bundled slash commands, meaning commands that come with Claude Code:

```
/simplify
/batch
```